# Questions and Answers: Claude's Design Plugin and Custom Design Skills

**What kind of work does the Design plugin for Claude cover?**
It speeds up design workflows across critique, design system management, UX writing, accessibility audits, research synthesis and dev handoff. Its range runs from exploration to pixel-perfect specs.

**Which skill produces specs for developers?**
Use `/design-handoff`, which ships with the plugin. It takes a design and generates developer handoff specs.

**Which skill handles user research?**
Use `/research-synthesis`, also part of the plugin. It turns user research into themes, insights and recommendations.

**Can a plugin skill be changed to match a team's standards?**
Yes. A plugin skill is a starting point, and a few minutes of conversation with Claude can customize it with your own practices and expertise. You can also save work you have already done as a skill of your own. One prompt offers both routes:

```
Make what we've done in this task so far into a skill, or edit the /design-handoff skill with my feedback.
```

**Is `/pattern-audit` a skill I create myself?**
Yes. It is a custom skill made by saving a pattern consistency audit, the Claude Cowork check that finds existing surfaces solving a design problem. Ask Claude for it like this:

```
Save this as /pattern-audit. It should take a pattern name, search Figma, the codebase, and Amplitude for existing instances, and write the side-by-side with a reuse recommendation to Design-system/Audits/<pattern>.md.
```

**When should that audit run?**
It should run before any new pattern enters review, as the default first step.